**Q: I know an npm update of Claude Code can cause EACCES on background sessions. I saw ENOENT instead. Separate bug?**

It can be the same thing. While `npm install -g @anthropic-ai/claude-code` is replacing the Claude Code binary, a failure to start a background session doesn't always name `EACCES`. In that reinstall window you may see `ENOENT` or `ENOEXEC`, and on Windows `EUNKNOWN` or `EPERM`. Try again once the install has finished.

`EUNKNOWN` deserves extra attention. If it keeps coming back across retries, the cause is different: usually a Windows software restriction policy, such as Group Policy or AppLocker, blocking the program being started.